**Q: When a customer emails a PDF drawing package, my sense is that the email text matters as much as the drawings. Does Claude for Manufacturing handle it that way?**

Yes, the email text counts. The plugin's customer-inquiry-intake skill covers the case where a request for quotation (RFQ) arrives as a PDF drawing package with something like "can you do this?" in the email body. According to the skill, the commercial terms are often in the email, while the technical content sits in the attachments. For that reason it says, "The email body is an input, not a covering note." Claude is therefore expected to extract from the message text as well as from the drawings when it fills in the intake.